**Surely agent memory and prompts get the same protection as vault secrets?**

*I assumed that the provider shields anything private in a Managed Agents setup. Our vault credentials never land in state, so I figured that memory documents don't either.*

The protection covers less than you assumed. Among the Managed Agents values that the Anthropic Terraform provider (beta) manages, two kinds stay out of Terraform state: vault credential secrets and a deployment's GitHub repository token. Both are write-only arguments, which Terraform sends to the API and never stores in state or plans. Agent system prompts, custom tool schemas and memory content are handled like ordinary configuration and sit in state in plain text. Plan output shows those same values unless they're marked as sensitive, so anyone who can read your state can read a memory document that Terraform manages.